Thirty days is as far back as a new-activity poll of remote (cloud-run) sessions may start in the Claude Compliance API. On `GET /v1/compliance/apps/sessions/remote`, a first-page lower bound from 10 days ago fits that window, whereas one from 45 days ago draws a 400 `invalid_request_error`. The window belongs to `order_by=updated_at` with `updated_at.gte` or `updated_at.gt`. A job that has to read older sessions lists them in the default order instead, which is `order_by=created_at`.